**Three ways to describe one point in an image sent to Claude**

A location in an uploaded image has three representations. *Processed pixels* are what Claude returns: positions in the image after it was resized to fit the model's limits. *Relative coordinates* are fractions from 0 to 1 along each axis. *Surface pixels* are positions on whatever you finally crop, draw on or click.

Going from processed pixels to relative coordinates is a division: x by the processed width, y by the processed height. This Python helper recovers those two numbers from the width and height of your upload, given the edge and token limits of the model's resolution tier (the defaults describe the standard tier):

```python
import math

def count_image_tokens(width, height):
    return math.ceil(width / 28) * math.ceil(height / 28)

def resized_size(width, height, max_edge=1568, max_tokens=1568):
    def fits(w, h):
        return (math.ceil(w / 28) * 28 <= max_edge
                and math.ceil(h / 28) * 28 <= max_edge
                and count_image_tokens(w, h) <= max_tokens)
    if fits(width, height):
        return (width, height)
    if height > width:
        resized_h, resized_w = resized_size(height, width, max_edge, max_tokens)
        return (resized_w, resized_h)
    aspect_ratio = width / height
    lo, hi = 1, width
    while lo + 1 < hi:
        mid = (lo + hi) // 2
        if fits(mid, max(round(mid / aspect_ratio), 1)):
            lo = mid
        else:
            hi = mid
    return (lo, max(round(lo / aspect_ratio), 1))
```

The second step is a multiplication. For a 1075x1520 upload, `(rel_x * 1075, rel_y * 1520)` is the point on the original file. The same pair of fractions serves a full-resolution scan or a screen equally well once that surface's dimensions are substituted.

Neither step contains an offset. Claude pads only the bottom and right edges, so `(0, 0)` remains the top-left corner and each axis scales independently. One guard belongs before the division: clamp x and y to the processed width and height. A point returned slightly beyond the edge would otherwise map outside your original.